**Reviewing a pull request that uses Claude API structured outputs on a HIPAA-enabled org. Which schema parts should I scan for patient data?**

Check four places in the JSON schema: property names, `enum` values, `const` values, and `pattern` regular expressions. None of them may contain protected health information (PHI). A patient's name used as a `const` value, or a list of patients in an `enum`, should fail the review.

The rule covers both structured outputs and tools defined with `strict: true`. For these features, the Claude API compiles each schema into a grammar and caches it separately from message content. Cached schemas don't receive the same PHI protections as prompts and Claude's responses, so move patient-specific details into message content.